A wedding-planning app extracts vendor quotes into JSON. Its call to `beta.messages.create()` passes two things: a dictionary describing the JSON shape, and an `output_config` that already sets `effort`. The developer knows the first argument is gone in the `anthropic` Python SDK 1.x and wonders where the shape goes now.

It goes into the `output_config` that is already there. The 1.x replacement for a dict `output_format={"type": "json_schema", ...}` is `output_config={"format": {...}}`, and when a call has an `output_config`, the `format` key is merged in beside the existing keys:

```python
# 0.x
client.beta.messages.create(
    ...,
    output_config={"effort": EFFORT},
    output_format={"type": "json_schema", "schema": Quote.model_json_schema()},
)

# 1.x
client.beta.messages.create(
    ...,
    output_config={
        "effort": EFFORT,
        "format": {"type": "json_schema", "schema": Quote.model_json_schema()},
    },
)
```

`Quote` is the app's Pydantic model and `EFFORT` its existing setting. Passing the class itself, as in `client.beta.messages.parse(..., output_format=Quote)`, is usually the better form.